**Briefing: safety oversight and participant records in the clinical-trial-protocol skill**

*For members of a monitoring board or study team reading a protocol drafted with Anthropic's clinical-trial-protocol skill from the anthropics/healthcare repository.*

The board's role depends on which version of Section 9.4.6 the protocol contains.

**Trials with interim analyses.** The DSMB (data and safety monitoring board) runs the analyses itself, while the sponsor and investigators stay blinded. After a look it recommends one of three courses: continue, modify or terminate. The protocol tells the board why it is looking (efficacy, futility or safety monitoring), how many looks there are, and when they fall, expressed in percent enrollment, months or events.

**Trials without interim analyses.** No formal efficacy or futility analysis takes place, and enrollment proceeds to completion unless a safety concern arises. A chartered DSMB or SMC (safety monitoring committee) still reviews aggregate data on a stated schedule, and the DSMB can recommend ending the trial. Continuous safety monitoring falls to the investigators.

**Where individual records appear.** Section 9.4.8 places participant-level data in appendix listings instead of summary tables. One listing holds every adverse event (AE) for every participant. Serious AEs, AEs leading to discontinuation, and deaths each get a separate listing, and deaths come with narratives. Further listings cover demographics, concomitant medications, laboratory values with their CTCAE (adverse event severity) grade, efficacy endpoints and protocol deviations. The sort order is treatment group first, subject ID second, and visit or date third. The skill gives these listings three purposes: supporting the summary tables and analyses, being available for regulatory inspection, and making individual participant patterns identifiable.

**Status of the draft.** According to the skill's README, a generated protocol is preliminary and does not constitute FDA or IRB determination or approval.